The example brief shown with the content-strategy skill in Anthropic's Small Business plugin has six headed parts. It begins with an "Executive Summary", followed by "Push hard (next 30 days)", "Hold steady", "Reposition / pause", "Seasonal opportunity" and "Recommended offers". The brief is written for a sample vintage clothing boutique and is labelled ready for owner approval. After the brief, the example ends with "Next steps", which covers that approval and the hand-off to another skill.